**How do I keep a visual from a Claude chat?**

*I've been taking screenshots of the diagrams Claude builds in its answers because I thought that was the only way to save them. But then I lose the sliders.*

Screenshots aren't your only choice. Hover over the inline visual and options appear. **Copy as image** copies the visual so that you can paste it into your notes next to the concept it explains. **Save as Artifact** keeps the interactive version, so you can reopen the sliders later or hold on to the visual past the conversation. Since the sliders matter to you, Save as Artifact is the one to pick; use Copy as image when a picture is enough.